**I've written my desktop driver class in Python. How do I hand it to Claude and shut it down cleanly?**

Open it in a `with` block and list it in the tool runner's `tools`. Here `MyDesktop` is your subclass of `BetaAbstractComputerToolset20260801` (beta, Claude Python SDK), `display` is your desktop wrapper, and `ask_user()` is your function that asks a person.

```python
from anthropic import Anthropic

client = Anthropic()
with MyDesktop(
    display,
    confirm=lambda context: ask_user(f'Allow the "{context.member}" tool?'),
) as desktop:
    runner = client.beta.messages.tool_runner(
        model="claude-opus-5-6",
        max_tokens=1024,
        tools=[desktop],
        messages=[
            {"role": "user", "content": "Open the calculator and compute 17 * 23."}
        ],
    )
    for message in runner:
        print(message)
```

If you override `close()`, call the parent method first, so that no call is still using the desktop when it closes:

```python
def close(self) -> None:
    super().close()
    self.display.close()
```